Farah's monitoring agent watches dozens of services through one MCP server. To cut down on requests, she tries to pack all her watches into a single call, but finds no array to put them in.

That is deliberate in the Model Context Protocol Events extension. Under SEP-3415 (created 2026-10-05, Final), each `events/poll` or `events/stream` request carries exactly one subscription. Batching is treated as a transport-level concern, and HTTP/2 multiplexing makes a request per subscription cheap.

Over Streamable HTTP, every request names its one event type in a header:

```http
POST /mcp HTTP/1.1
Mcp-Method: events/poll
Mcp-Name: incident.created
```

Farah sends one such request for each subscription. If her client has many subscriptions and runs on HTTP/1.1, she should expect to coalesce them at the transport and not in the protocol.